**`availableModels` in a GovCloud gateway policy**

`availableModels` is a key in a Claude apps gateway policy, the managed settings applied by identity provider group. In an AWS GovCloud (US) setup on Amazon Bedrock, you need such a policy when the `models` block omits Claude Code's default model or its Haiku model for background tasks. Set the key to the `id` of each entry in `models`, and have sessions start on a model the policy allows. Note that your first policy can turn off settings from other managed sources.